A UK pension fund's portfolio manager wants to see how the Gilt future stood against its deliverable bonds on a day last month, and wonders what she must supply to get the analysis.

The `/analyze-bond-basis` command in the LSEG Financial Analytics Plugin (partner-built, in Anthropic's anthropics/financial-services repository) asks for two inputs. The required one is the bond future's RIC, the identifier of the contract. The optional one is a market data date, which defaults to today. The command's example RICs are FGBLc1 for the Euro Bund, TYc1 for the US 10Y Note and FFIc1 for the UK Gilt.

She starts with the Gilt RIC:

```
/analyze-bond-basis FFIc1
```

Because she cares about a past day, she also gives that market data date. Had she left it out, the analysis would use today's date.